# Security review: who can approve a Managed Agents tool call?

**Scope.** This review covers a TypeScript client built on Anthropic's reference custom tool loop for Claude Managed Agents (beta namespace, `@anthropic-ai/sdk` 1.19.0 or later). The agent has a custom tool, `issue_refund`, that the client runs and that needs approval.

**How a call reaches execution.** The loop computes a state with `states.get(call.id) ?? call.evaluated_permission`, where `states` holds decisions seen in session events. For `ask`, it prompts the user and sends `{ type: "user.tool_confirmation", tool_use_id: call.id, result: approved ? "allow" : "deny" }`, whether the call is custom, built-in or MCP. For `allow`, it runs the tool, but only for an `agent.custom_tool_use` call. It does nothing for `deny`, for `closed`, or for a non-custom call in any state other than `ask`. A custom call with an unexpected permission value is never executed: the loop raises an error and the process exits.

**What counts as a decision.** A confirmation lacking `processed_at` is merely queued, and the server may still drop it, so the loop skips it. An event's ID enters the `seen` set only after `processed_at` is set. Among processed confirmations, the earliest one wins:

```typescript
if (!states.has(event.tool_use_id)) states.set(event.tool_use_id, event.result);
```

**Finding.** The loop does not check the sender. That lets another client or an earlier run of the process approve a call, and it also lets a script approve its own call if it can use an API key, a Claude API access token or a self-hosted worker's cloud credentials.

**Remedy.** Put those credentials beyond the reach of scripts. If they cannot be moved, have the client record the user's answer before it sends the confirmation, and run an `ask` call such as `issue_refund` only when that record says allow.